**Q: My hookify rule needs to match `console.log(` literally. Can I just paste that text in as the pattern?**

Not quite. Hookify, a plugin in the anthropics/claude-plugins-official repository, treats a rule's `pattern` as a regular expression. Its writing-hookify-rules skill explains that most characters match themselves, so `rm` matches "rm", but special characters need a backslash to be taken literally. A bare `.` means any character, so a literal dot is written `\.`. Literal parentheses are written `\(` and `\)`, and literal square brackets are written `\[` and `\]`. Your text contains both a dot and an opening parenthesis, so the escaped version is:

```yaml
pattern: console\.log\(
```